Yuki, a QA lead at a toy manufacturer, keeps a list of unreleased product code names in a Bedrock word filter. She asks Claude Code, connected through the company's Claude apps gateway, to read a file containing one of those names, and nothing is blocked.

The file's contents arrived as a tool result. Tool results hold what Claude's tools return, such as file contents and web pages. An Amazon Bedrock guardrail applied through a `guardrail` block on the gateway's Bedrock upstream (Claude Code v2.1.281 or later on the gateway server) can't be counted on to evaluate them. In Anthropic's testing, a word filter didn't evaluate tool results, with or without input tags.

Changing `input_tagging`, the v2.1.316 key that sets where the gateway tags text, is therefore not a fix to rely on. Yuki should plan as though files and web pages that Claude reads may pass unchecked by the guardrail.